`description` and `required` are two optional fields of `PromptArgument`, the type that describes an argument a prompt can accept in the Model Context Protocol (MCP) 2026-07-28 schema. `description` is a string holding a human-readable description of the argument. `required` is a boolean stating whether the argument must be provided. Both appear in this argument, which belongs to a prompt named `code_review`:

```json
{
  "name": "code",
  "description": "The code to review",
  "required": true
}
```